**Choosing the color that represents a Workspace in the Anthropic Console**

The Anthropic Console represents a Workspace with a color, and that color can be picked when the Workspace is created through the Claude API. It is written as a hex code of at most 7 characters that fits `^#[0-9A-Fa-f]{6}$`. A code such as `#6c5bb9` fits, whereas a three-digit form like `#FFF` or a code missing its `#` does not. Supplying a color is optional, and on `POST /v1/organizations/workspaces` the parameter for it is `display_color`.

```json
{"name": "Staging", "display_color": "#6c5bb9"}
```